Dmitri, a QA lead, saw an automated review claim that a change broke a team rule. He wants to know how such a finding earns its place in the report, and whether anything confirms that the rule is really written down.

In the Code Review Plugin from Anthropic's claude-plugins-official repository, every issue is scored independently from 0 to 100. The scoring considers the strength of the evidence and verification. A threshold, 80 by default, then filters out low-confidence issues.

Findings about CLAUDE.md, the file that holds a repository's guidelines, get an extra check: the scoring verifies that the guideline explicitly mentions the issue. The plugin's sample comment shows the cited rule beside the finding, as in `Missing error handling for OAuth callback (CLAUDE.md says "Always handle OAuth errors")`.